# Worked Example: Scoring One Python Test Case From Start to Finish

This example follows a single test case through code-based grading, in which a Python script checks code produced through the Claude API.

**The test case.** Each dataset entry states the task and the expected output format. The `format` field is required, since it is how the code grader chooses a validator.

```json
{
    "task": "Create a Python function to validate an AWS IAM username",
    "format": "python"
}
```

If a prompt generates your dataset, adding `format` to that prompt's example output structure gets the field included automatically.

**Choosing the validator.** The generated text is stored in `output` and passed to a dispatcher, where `validate_json` and `validate_regex` are the checks for the other two formats:

```python
def grade_syntax(output, test_case):
    if test_case["format"] == "json":
        return validate_json(output)
    if test_case["format"] == "python":
        return validate_python(output)
    return validate_regex(output)
```

The value here is `"python"`, so the first test fails and the second one matches.

**Checking the syntax.** `validate_python` builds an abstract syntax tree from the stripped text:

```python
import ast

def validate_python(text):
    try:
        ast.parse(text.strip())
        return 10
    except SyntaxError:
        return 0
```

Assume the function parses, so the syntax score is 10.

**Merging the scores.** Inside `run_test_case`, the function that handles one test case, the syntax score is averaged with the score from `grade_by_model`, the model grader that judges whether the task was followed:

```python
model_grade = grade_by_model(test_case, output)
model_score = model_grade["score"]
syntax_score = grade_syntax(output, test_case)

score = (model_score + syntax_score) / 2
```

Suppose the model grader returned 8. The final score is (8 + 10) / 2 = 9. Had `ast.parse` raised `SyntaxError`, the same model score would have produced (8 + 0) / 2 = 4.